Background tasks for MCP tools are a Claude feature in which an MCP tool call can start a long-running task that runs in the background. The feature depends on a connector that supports tasks. It applies to new chats in the unified Claude experience and to Claude Code on the web. Once the task is ready, Claude picks up the result.